**Parsing Claude's JSON output safely in Python**

To avoid calling `json.loads` on output that may not match your schema, check how the Claude API response ended before reading it. Request schema-constrained JSON with `client.messages.create()` and an `output_config` format of type `json_schema`. Gather the text of each `text` block and parse the final one, but only in the success branch; every other branch reports nothing usable. The condition for success is a `stop_reason` of `end_turn`.

```python
import json
import anthropic

client = anthropic.Anthropic()

schema = {
    "type": "object",
    "properties": {"city": {"type": "string"}},
    "required": ["city"],
    "additionalProperties": False,
}

response = client.messages.create(
    model="claude-opus-5-6",
    max_tokens=1024,
    messages=[
        {"role": "user", "content": "Extract the city: The meetup is in Lisbon."}
    ],
    output_config={"format": {"type": "json_schema", "schema": schema}},
)

if response.stop_reason == "end_turn":
    texts = [block.text for block in response.content if block.type == "text"]
    print(json.loads(texts[-1])["city"])
else:
    print(f"No usable output: {response.stop_reason}")
```